**When several prompt cache controls conflict in Claude Code**

Four names can influence the prompt cache lifetime of Claude Code's main conversation, so conflicts need an order. The `promptCacheTtl` setting and the `ENABLE_PROMPT_CACHING_1H` variable both lose to the explicit TTL variable that takes `5m` or `1h`. That variable, available from Claude Code v2.1.242, loses in turn to `FORCE_PROMPT_CACHING_5M`. The control occupying this middle position, above the first two and below the forced override, is `CLAUDE_CODE_PROMPT_CACHE_TTL`.